**"Claude stopped answering me"**

A grants officer messages the help desk: Claude has been refusing her requests since mid-morning, and she wants to know when it will work again.

She has probably hit a spend limit. Every seat tier in Claude for Government sets two limits per user, one over **5 hours** and one over **7 days**. Reaching either one causes further requests to be refused until that particular limit resets. An organization owner can check by opening the **Users** page in the admin portal and finding her card. The **Usage** bars there show how much of the 5-hour and 7-day limits she has used, and hovering over the bars shows when each one resets, which gives the help desk a time to tell her.